Claude's memory leaves out personal or sensitive subject matter by default. Anthropic's August 25, 2026 announcement lists health, race, ethnicity, religious beliefs, politics, and gender identity as examples, along with other similar areas. These topics are not stored unless the user opts in by turning on the setting "include sensitive topics in memory," which starts out switched off.